Large documents and a strong need for precise information retrieval are the two conditions under which ordinary search with a large language model can come up short. Such search normally relies on retrieval-augmented generation (RAG), where the system finds relevant documents and gives them to the model, but a basic version of RAG might not be enough under either condition. A team using Claude on a collection of long legal documents may meet both at once. The more advanced RAG technique suited to these cases is known as summary indexed documents.